# A note to a new teammate about the nightly comparison job

You asked why our integration reads the Claude Compliance API twice for what looks like the same data. The Security posture endpoint answers with current results and keeps no history. The Activity Feed supplies the attestation activities that we store in our security information and event management (SIEM) system, and it can deliver an activity late. Either one can therefore show a change that the other lacks, and comparing them once a day tells us what our store is missing. If we only reported current results, we could skip the check.

You will sometimes see an attestation with no activity behind it. The feed does not record every change, so an attestation can predate the feed's first activity for its security control. Rarely, a change produces no activity at all.

The job authenticates with a Compliance Access Key that covers the organization. The endpoint takes `read:compliance_org_data` and the feed takes `read:compliance_activities`; a key with `read:org_audit` works for both.

Each run waits until the day's daily re-read of the feed completes, so that late activities are already stored. It then does six things:

1. Lists the linked organizations and collects each `uuid`.
2. Calls the endpoint once per organization.
3. Sets aside whatever the set-aside rules say cannot be compared.
4. Groups the remaining attestation activities by control and keeps the newest by `created_at`, which leaves one activity per control or none.
5. Finds the one decision-table row that each control fits, with a verdict of Match, Expected, or Look into.
6. Acts on the verdicts.